**Two of my Claude Code sessions were going back and forth nicely, and then after lots of replies they went quiet. Do I have to restart them?**

A restart isn't the fix. With cross-session messaging, where Claude in one Claude Code session sends text to another of your sessions, a long exchange can pause or stop once many replies have piled up. To get it moving again, go to the sending session and type a prompt there. One sign that you're in this situation is a `SendMessage` tool result that begins `Not delivered: this session keeps answering other sessions`. A prompt from you in the session that shows that result resumes its sending.